**I was given Claude Design Admin with "Can manage," yet I can't make a design system from Artifacts the company default. Is that a bug?**

No, the permission doesn't reach Artifacts. Claude Design Admin applies only to the standalone Claude Design app at claude.ai/design. There, Enterprise plans can reserve three actions for users in custom roles with the permission set to "Can manage": publishing a design system across the organization so anyone can attach it to a project, setting the default that new projects use automatically, and permanently deleting a design system. It doesn't let anyone share, set as default, or delete a design system created in Artifacts. In Artifacts, setting the organization default takes an Owner or Primary Owner.